**Running the agent on the brewery's own hardware**

A developer who builds batch-tracking software for craft breweries wants her recipe-scaling agent to run its tools on servers that her company already operates. Self-hosted Claude Managed Agents fits that goal, but it isn't open by default, so her first task is getting access.

There are two routes. If no organization that she belongs to has access, she contacts her Anthropic account team and requests it. If she already belongs to a Claude Console organization that has access, no new request is needed. She signs in to the Claude Console at https://platform.claude.com, switches to that organization, and reloads the page she was viewing. Access is held by the organization, so signing in isn't the whole job: she also has to switch to the organization that has it.